"How Anthropic's Legal team uses Claude" is an Anthropic guide describing four Claude-powered workflows that the company's own legal team has built into daily practice. The four are marketing review, outside business activity review, privacy impact assessments, and contract redlining. According to the guide, each workflow targets work that follows a standard shape, and a lawyer reviews the result before anything moves downstream.